Short-lived credentials, issued at launch time by a secrets manager or broker, are the stronger form of credential isolation for local Model Context Protocol (MCP) servers. They take the place of static tokens and go a step beyond the basic practice of giving each server its own narrowly scoped token. A companion habit applies at the end of a server's life on your machine: if you decide to remove an MCP server, rotate anything that it held.